A run that stops after a single turn, with `MAX_TOTAL_SUBTASKS` at 2 instead of 200, points to a test setting left on in Anthropic's Python example of an orchestration mode (default fan-out to parallel subagents on the Claude API). That shortened behavior exists for an automated documentation harness, which only checks that the file compiles and finishes fast. To get the real orchestration, remove the environment variable behind it, `DOC_TEST_MODE`.